**Q: Only touching the tool definitions mid-conversation, never the assistant turns. Thinking blocks should stay valid?**

They won't on a Claude model with preserved thinking. Rebuilding the tools during a conversation invalidates every thinking block positioned after the change, even when the assistant turns themselves are untouched, and the request can get a 400 error from the Claude API.

Editing an earlier message has the same effect, as do rebuilding the system prompt and summarizing earlier turns in place. The recommended approach on these models is an append-only history, with mid-conversation system messages and server-side context management taking the place of edits. Anthropic documents the steps for changing tools or instructions without failing the prefix check.